**Progressive discovery in MCP**

Progressive discovery is a planned effort of the Core Primitives Working Group in the Model Context Protocol (MCP) roadmap last updated 2026-11-16. It would define what an experimental server-side discovery mechanism looks like, so that clients learn a server's tools and resources as they need them instead of ingesting the full catalog up front. The effort targets servers with large sets of tools, resources and other primitives. It is also meant to have a defined interaction with the roadmap's caching work. The item is not a firm commitment.